# Troubleshooting a literature review in Claude

**The Word roadmap looks bare in the chat.**
You may be looking at the preview. Claude's in-chat previews show basic structure only, and they leave out the full formatting, color-coding and design elements of the Word document. Download the file and open it. That is also where you make edits.

**The downloaded file still looks plain.**
Check whether your prompt contained any design language. With no design cues, Claude opts for default styling. Add specific phrases, for example "beautifully designed", "premium research tool" or "clear visual hierarchy", and Claude can apply unique typography, color and formatting choices.

**Claude works only with the papers you gave it.**
Connect PubMed. That connection is what allows Claude to search the full PubMed database for papers you don't yet have.

**Claude doesn't know which papers you have already read.**
Connect the Google Drive integration. Claude can then search your existing collection, identify the papers you have read, and organize new findings next to your current library.

**Uploading your library by hand takes too long.**
The Google Drive integration addresses this as well, because no manual uploading is required once it is connected.

**The research you need is held in a database other than PubMed.**
Claude reaches outside databases through connectors. Look in the directory for more connectors that cover databases beyond PubMed.